**Got an ID-JAG from the IdP. Do I send it straight to the MCP resource server?**

No. In the flow of SEP-990, the Model Context Protocol (MCP) proposal created on 2025-06-04, the ID-JAG goes to the MCP authorization server. The ID-JAG is the token that the enterprise identity provider (IdP) returns in exchange for the client's ID Token. Your MCP client includes it in a token request, the authorization server validates it, and the response is an MCP access token. That access token is what the client uses when calling the resource server.

SEP-990 has Final status and preserves the design as accepted, without later protocol changes, so verify the details against the current MCP specification and its changelog.